A status line at the front of the system prompt removed every cache read in Anthropic's August 18, 2026 test on Claude Sonnet 5 with the 5-minute prompt cache. Cache reads are prompt tokens served from the cache, and the line that eliminated them was only 25 tokens long. The 20-issue triage job averaged $4.24 USD per run in that arrangement and $4.28 USD in a later re-run. The same job cost less than that with caching off.